Claude Tag places governance and billing in the organization's hands through claude.ai. Access controls and spend limits are both set in claude.ai admin settings, and usage of Claude Tag is billed to the organization's usage balance. These are among the parts that Anthropic's hosted Slack app takes care of, where a team building its own bot on the Claude API would call the API with its own key.